A platform engineer at a logistics company keeps her infrastructure in Terraform and wants her team's first AI agent defined the same way. She asks what the smallest valid definition looks like.

The Anthropic Terraform provider manages an Anthropic organization and its Claude Managed Agents resources as code. It is in public beta, so breaking changes may require configuration updates. `terraform init` installs it from the Terraform Registry for configurations that use `source = "anthropics/anthropic"`, the only official source address.

An agent is declared with the `anthropic_beta_agent` resource, which manages a Managed Agents `agent`. It has two required arguments: `model`, which identifies the model, and `name`, a human-readable name for the agent. Every other argument is optional.

```terraform
resource "anthropic_beta_agent" "example_beta_agent" {
  model = { id = "claude-opus-5-5" }
  name  = "My First Agent"
}
```